**If a user renames or retags a Claude Agent SDK session five times, am I rewriting a large transcript five times? And which value sticks?**

The most recent call wins, and the cost is small. In the Python Claude Agent SDK (v0.1.51 or later), `rename_session()` and `tag_session()` append a metadata entry to the session's transcript instead of rewriting it.

```python
from claude_agent_sdk import rename_session, tag_session

rename_session(session_id, "First title", directory=DEMO_DIR)
rename_session(session_id, "Haiku corner", directory=DEMO_DIR)
tag_session(session_id, "favorite", directory=DEMO_DIR)
```

With `DEMO_DIR` as the project directory, the next `list_sessions()` read shows `custom_title` as `"Haiku corner"` and `tag` as `"favorite"`. A tag is a single string rather than a list, so a later tag replaces the earlier one.